Five or six tasks for each teammate is the amount that keeps a group of cooperating Claude Code instances productive and leaves room to move work away from one that is stuck. Users don't have to divide and hand out the work by hand, though they can request smaller pieces when too few tasks are being created. The session that does the splitting, assigning and reassigning automatically is the lead of an agent team, an experimental Claude Code feature switched on with `CLAUDE_CODE_EXPERIMENTAL_AGENT_TEAMS=1`.